**We just moved to Claude's Team plan. A colleague says file creation starts with no network access until I, the owner, switch it on. Is that right?**

Not for Team. Code execution and file creation, which lets Claude run code to produce files in a conversation, is already enabled at the organization level on the Team plan. The Allow network egress toggle, which governs whether that code can reach the network, starts on too, with access limited to package managers only. As an organization owner, you can alter either default in Organization settings > Capabilities. There you can disable the whole feature for the organization, pick a different level of network access, or shut network access off.